**Q: Our system prompt grew pretty huge, and Claude now seems to think on questions that don't need it. Are those related?**

They can be. With adaptive thinking, where Claude decides how much to reason (Claude 4.6 and later models and Claude Mythos Preview), a large or complex system prompt can lead to more frequent thinking than you want. One fix is stating when thinking is warranted:

```text
Thinking adds latency and should only be used when it will meaningfully improve
answer quality - typically for problems that require multistep reasoning. When in
doubt, respond directly.
```

Depending on the model, effort can be the better control. On Claude Fable 5.2, lower the effort level instead of adding this prompt, and on Claude Sonnet 5.6, try `low` effort first.